**Input trimming on top of prompt caching: measured savings on Claude Sonnet 5**

Prompt caching and input trimming are two ways to lower a Claude API bill without trading away quality. Caching lets repeated prompt content be billed as cache reads. Input trimming sends fewer tokens in the first place. Anthropic measured both on an agent job that triages 20 issues, and on a long variant of that job, using Claude Sonnet 5 on August 19, 2026. Each setting ran three times. The requests carried no thinking setting, so thinking stayed at the model's default.

Input trimming in this measurement meant two things: image resizing, and tool search, which holds tool definitions marked `defer_loading` behind a search tool instead of loading them all.

| Setting | 20-issue job | Long job |
| --- | --- | --- |
| Prompt caching only | $0.57 USD | $1.38 USD |
| Caching plus input trimming | $0.42 USD | $1.09 USD |
| Saving from trimming | 26% | 21% |

Trimming still saved money after caching was on, but the caching-off baseline shows which lever did more. With caching off, the 20-issue job cost $3.36 USD a run. Caching and trimming together took 88% off that figure, or 87.5% when computed from the unrounded means.

Every cost is the mean of three runs. Anthropic computed it from the usage fields in the responses at Claude Sonnet 5's list prices, where cache writes cost $2.50 USD and cache reads cost $0.20 USD per million tokens. Those two rates belong to Claude Sonnet 5. The price of a cache read differs by model, so repeating the calculation on another model requires that model's own rates.